The tres-rollup-review skill (TRES Finance plugin for Claude Code) formats its output by mode. In Mode A, the pre-create gate, it returns one line per candidate rule to the tres-rollup-rules skill, plus any overlap notes:

```
<#> <name>: PASS (<subtx>/<tx> sub-txs)
DROP — <reason>
FIX — <change>
```

In Mode B, the standalone review, it writes one findings block per rule as a flat bullet list, each bullet with concrete evidence. Checks that found nothing are omitted, and the impact line is always included.